**Disabling `bash` to protect a read-only store's local copy**

Disabling the `bash` tool for an agent is the first step in keeping the local copy of a read-only memory store unchanged in a Claude Managed Agents self-hosted sandbox (beta). The second step is to give that agent no custom tools or MCP servers that write to the sandbox's filesystem. Both steps are needed because `access: "read_only"` makes the `write` and `edit` tools refuse changes, while changes made through those other tools are not blocked locally.